An organization on Claude Models on Google Cloud (Anthropic managed) that wants to hold its own encryption key creates it in Google Cloud KMS. One on Claude Platform or Claude Enterprise has a wider choice, since keys from AWS KMS, Azure Key Vault, and Google Cloud KMS all work with those two products. These pairings apply to customer-managed encryption keys (CMEK), which Anthropic uses to encrypt certain data at rest.